Personalization code in a fitness-planning app on Claude Opus 5.5 refreshes the opening user message with new stats on every turn. The developer wants to recognize what the Claude API says about that kind of rewrite.

The self-test of `drop_block_probe.py`, the Python probe for preserved thinking, reproduces this edit. It mints a `thinking` block, whose `signature` records the messages before it, and later replays the block with the first user message edited, using the `thinking-binding-controls-2026-08-01` beta. The response should hold one entry in `input_transformations`:

```text
{"type": "thinking_dropped", ...}   with   reason: "prefix_binding_mismatch"
```

On the Claude API, the diagnosis header should also name the shape of the edit as `pattern=first_message_rewritten`. With `--mode error`, the edited replay returns a 400 in place of the entry. If no drop appears, the probe prints `NOT WIRED`, and the check is not running for that request.